**Q: CVP on Amazon Bedrock: available to everyone who gets approved?**

Don't count on it without checking. On Amazon Bedrock, availability of the Cyber Verification Program (CVP) is limited. CVP is one of Anthropic's verification programs, in which access is granted to an organization and then turned on for each platform the organization uses.

If you're an admin moving an organization from Claude Enterprise to Claude Desktop on a cloud provider and Bedrock is your target, look up who is eligible in the Cyber Verification Program article in the Claude Help Center before your plan relies on CVP access there.